A voice profile gains corrections over time, and those corrections need to stay with the profile they refine. This holds whether Claude Cowork learned the style from connected mail or from a folder of exported samples. To keep the `/my-voice` profile and subsequent corrections attached, the person creates a project during setup.